**I was hoping the MCP Security Interest Group would put together a step-by-step lockdown guide for the host app and cloud platform my team uses. Would they take that on?**

No. Product-specific hardening guides are out of scope for the Model Context Protocol (MCP) Security Interest Group. Step-by-step configuration for an individual host application or cloud platform counts as documentation for that product rather than protocol work. The group's documentation effort goes into authoring and reviewing entries in the MCP Security Best Practices guidance. Another exclusion matters when you describe your setup to the group: competitively sensitive or non-public business information is also out of scope, per the MCP Antitrust Policy.